`client_id_metadata_document_supported` is the OAuth metadata field through which a server advertises that it accepts Client ID Metadata Documents, meaning HTTPS URLs used as client identifiers that point to JSON metadata. Under Model Context Protocol (MCP) proposal SEP-991 (created 2025-07-07), a supporting server publishes:

```
client_id_metadata_document_supported: true
```

Clients detect this support, and if it is unavailable they can fall back to Dynamic Client Registration (DCR) or pre-registration. SEP-991 is Final and kept as a historical record; the current MCP specification is authoritative.